While trying Anthropic's spreadsheet sample app, Fatima collects three problems: something in the app itself seems broken, she has a question about the API, and she is confused by part of the agent library. She also wonders what terms the code comes under.

The Claude Agent SDK Excel Demo is sample code for demonstration purposes, released under the MIT license and provided as-is. Each kind of problem has its own destination:

- Problems with the demo go to GitHub Issues at github.com/anthropics/sdk-demos/issues.
- API questions go to Anthropic Support at support.anthropic.com.
- Issues with the Claude Agent SDK are directed to the SDK documentation.

Fatima files the app bug on GitHub, takes the API question to Anthropic Support and looks up the library question in the Claude Agent SDK documentation. The Excel Demo remains for local development only and should not be deployed to production or used at scale.